**Before I point a teammate at the Logs page on Claude Platform on AWS: what will they see in each entry, and what controls who gets in?**

An entry on the Claude Console **Logs** page holds metadata about one request, such as its time, model, workspace, token counts, and status. The text of the exchange is absent, because log entries include neither prompts nor responses. Entry to the page takes the Admin role, so your teammate has to sign in as Admin. IAM action checks play no part once they're there: **Logs** doesn't use the AWS gateway, where those checks happen, and its requests reach Anthropic directly. The control you have is over which principals can select Admin at sign-in.